# Decision guide: prefix match or exact subjects for a Claude Tag AWS role

The trust policy of an IAM role connected to Claude Tag filters identity tokens on `identity.anthropic.com/agents:sub`. Each subject is your organization's Subject prefix followed by the ID of an agent, which is Claude's identity in one Slack channel. There are two ways to write the filter.

**Prefix match.** `StringLike` with the Subject prefix plus `*` is the minimum. It lets in every agent in your organization.

**Exact subjects.** `StringEquals` with a single full subject, or a JSON array of full subjects, is the strongest form, and it is the one to use where your use case allows. A channel's **Advanced** tab can supply its subject. If the tab shows none, sign in once under the prefix match and take the subject from CloudTrail. Verify that a subject begins with your Subject prefix before you add it.

Choosing exact subjects brings upkeep:

- **New agents are refused until listed.** A new channel gets its own agent, with exceptions such as a public channel shared across workspaces in your Enterprise Grid. Every group DM has its own agent too, as does each direct message from a member without a Claude account.
- **IDs can change.** Deleting and recreating a Slack channel changes its agent ID. Sharing a channel with another workspace in your Enterprise Grid, or ending that sharing, can also change it. Update the policy whenever the ID changes.
- **One subject can cover several sessions.** Once a public channel is shared inside your Enterprise Grid, other sessions, such as those in other public channels shared the same way, can use its agent ID. A rule pinned to that subject accepts tokens from all of them.